**The thread stream endpoint in Claude Managed Agents**

`GET /v1/sessions/{session_id}/threads/{thread_id}/stream` is the event stream of a single thread in a Claude Managed Agents session (beta header `managed-agents-2026-04-01`). It is the only place where a child thread's text previews appear, a preview being the text shown while the model is still generating it. Previews are thread-scoped by design: each connection previews only the thread it reads, and for the session-level stream that thread is the primary one.